**Pull request description: add a thinking-retention table to the Claude model router (Python)**

*Purpose.* Our router sends thinking-enabled Claude API conversations to several models. Its context estimate needs to know whether thinking blocks from previous assistant turns stay in the context window, and that default varies by model.

*Change.* A lookup keyed by display name, used only inside our code:

```python
KEEPS_PREVIOUS_THINKING = {
    "Claude Opus 4.5": True,
    "Claude Sonnet 4.6": True,
    "Claude Haiku 5.5": True,
    "Claude Haiku 4.5": False,
    "Claude Fable 5.2": True,
    "Claude Mythos 5.2": True,
}
```

*Rules for adding rows.*

- Opus: `True` for Claude Opus 4.5 and later, `False` for earlier versions.
- Sonnet: `True` for Claude Sonnet 4.6 and later, `False` for earlier versions.
- Haiku: `True` for Claude Haiku 5.5, `False` for every Haiku model through Claude Haiku 4.5.
- Fable: `True` for Claude Fable 5.2, Fable 5.1 and Fable 5.
- Mythos: `True` for Claude Mythos 5.2, Mythos 5.1, Mythos 5 and Mythos Preview.

`False` means that the API automatically strips the earlier blocks from the history when we pass them back.

*Known limits.* The table records defaults only. A route that uses thinking block clearing can reverse its model's default either way, dropping blocks on a keeping model or retaining them on a stripping one, so such a route must bypass the lookup.

The table also says nothing about the current turn's thinking. Those tokens are a subset of `max_tokens`, and they count against both the context window and rate limits. With adaptive thinking, Claude determines its thinking allocation dynamically, so the router can't treat that amount as a constant across requests.